**Q: What are the fastest sanity tests to show that my Zoom Scribe setup basically works?**

The Scribe runbook in the partner-built Zoom plugin for Claude lists several quick probes to run before deep debugging. Start by confirming that JWT (JSON Web Token) generation works locally. Next, send a known small file to the transcription endpoint and check that the call succeeds:

```
POST /aiservices/scribe/transcribe
```

For batch mode, a submit should return `201` along with a `job_id`. Finally, check that webhook signature verification works with the secret that you configured.